A site reliability engineer has a service that launches Claude Code as one step in handling a request. In his tracing dashboard the service's work and Claude's work show up as unrelated pieces, and he has been matching them by timestamp.

Claude Code 2.1.110, released April 15, 2026, added distributed trace linking for this case. SDK sessions and headless sessions, meaning non-interactive runs, began reading two variables from the environment: `TRACEPARENT` and `TRACESTATE`. The engineer's service could place its trace values in those variables in the environment of the session it starts, and Claude Code would read them from there to link the traces. The change was announced for SDK and headless sessions, which matched how his service ran Claude Code.